Four nested pieces make up a cached return value from a Java runnable tool, a tool that the Claude API's beta tool runner executes on Claude's behalf. Innermost is an ephemeral cache marker for prompt caching. Around it is a text block holding the output, then a content block inside a list, and outermost the result content. Since the outer `tool_result` block cannot currently be marked in Java, this nesting is the route to caching. In order, the names are `BetaCacheControlEphemeral`, `BetaTextBlockParam`, `Content.Block.ofText` and `Content.ofBlocks`. Here `SearchDocuments` is the tool's input class.

```java
BetaRunnableTool tool = BetaRunnableTool.of(SearchDocuments.class, input -> {
    String largeResult = "...";
    return BetaToolResultBlockParam.Content.ofBlocks(List.of(
        BetaToolResultBlockParam.Content.Block.ofText(
            BetaTextBlockParam.builder()
                .text(largeResult)
                .cacheControl(BetaCacheControlEphemeral.builder().build())
                .build())));
});
```